**Many sessions, one account: how do I tell whose outputs are whose?**

*We run a batch of Claude Managed Agents sessions every night, each writing a report. I don't want to sift through everything we've ever uploaded to find one run's files.*

Filter the Files API List operation by `scope_id`. With that filter, results are limited to files written to `/mnt/session/outputs/` by the session it identifies. With no filter, List returns all files uploaded to the account.

```ts
// TypeScript syntax
await client.beta.files.list({ scope_id, betas: ["managed-agents-2026-04-01"] });
```

The REST form is `GET /v1/files?scope_id=...`. Since the scoped list covers that particular directory, have each nightly agent save its report under `/mnt/session/outputs/`, then make one scoped call per session.